**Q: What's the exact string for `client_assertion_type` when getting an Okta token for Claude federation, and what else goes in the body?**

Use `urn:ietf:params:oauth:client-assertion-type:jwt-bearer`. For Workload Identity Federation (WIF) with the Claude API, you POST four form fields to your Okta issuer URL with `/v1/token` appended. In Python:

```python
import os
import httpx2

response = httpx2.post(
    f"{os.environ['OKTA_ISSUER']}/v1/token",
    data={
        "grant_type": "client_credentials",
        "scope": "anthropic.access",
        "client_assertion_type": "urn:ietf:params:oauth:client-assertion-type:jwt-bearer",
        "client_assertion": build_signed_client_assertion(),
    },
)
```

`anthropic.access` is an example scope name. Send one that your service app has been granted, because Okta rejects `client_credentials` requests without a granted scope. `build_signed_client_assertion()` stands for code that builds the `client_assertion`: an RFC 7523 JWT signed with your Okta app's private key.